**Q: Would any valid service-account token from my namespace be enough to fetch a work item in `sandbox_claim` mode?**

A: It wouldn't. On the claim path, `cma-dispatcher` (anthropics/anthropic-cli) sends the bearer token from a `GET /work-item` request to a Kubernetes TokenReview for the audience `cma-dispatcher`. Three things must be true of the token:

1. It verifies for that audience.
2. It belongs to `system:serviceaccount:<namespace>:<sandbox service account>`, the account set by `-sandbox-service-account` (`cma-sandbox` by default).
3. It carries `authentication.kubernetes.io/pod-uid`.

Sandbox pods satisfy these with a projected service-account token, and the pod UID is what selects the CMA work item. The GKE add-on's admission policy bans kubelet-issued credentials in sandbox pods, so it needs the direct path instead.